**`allowManagedPermissionRulesOnly` and VS Code permission cards**

`allowManagedPermissionRulesOnly` affects how permission cards look in the VS Code extension as of Claude Code 2.1.331. When the setting is set and a card would offer an allow rule, that card shows just two choices, Yes and No. On those cards, pressing key 2 now answers No.

```
allowManagedPermissionRulesOnly
```